A perfume brand's creative director asks Claude for one moody, film-like shot of a woman at a window, with no cuts. Later that day a colleague asks for a creator-style ad in several segments and names no model. Which request should go to Sora 2?

The QuickDesign skill in anthropics/claude-plugins-community marks Sora 2 Image-to-Video (`sora2-i2v`) as opt-in and tells Claude to use it only in two cases. The first is when the user explicitly opts in for audio quality, with words such as "Sora 2", "use Sora" or "Sora kalitesi". The second is when the brief is a "cinematic single-shot" and not multi-segment UGC (user-generated-content style video).

The director's brief fits the second case. The colleague's request meets neither condition, and the skill adds that Sora 2 would let the voice drift across its cuts.